**Capping monthly spend for each person on a team in Claude Enterprise**

To cap what each member of a team can spend per month, a Claude Enterprise organization on usage-based billing attaches a limit to that team's group. The amount is per user and monthly. Setting it starts at Organization settings > Usage: pick the "By group/tier" tab under Spend limits, click "+", choose the group, enter a custom limit, and confirm with "Add spend limit." This feature is called a group spend limit, and it isn't relevant to organizations on other billing.